Priya is writing the HTTP layer of an MCP client for a video-captioning service. Her captioning jobs run for a long time, and she needs to know which headers belong on the requests that check, answer or stop a job.

SEP-2663, the Model Context Protocol (MCP) Tasks Extension proposal (created 2026-04-27, status Final), covers this case. A task is a handle that a server returns from `tools/call` instead of a final result. Whenever `tasks/get`, `tasks/update` or `tasks/cancel` travels over the Streamable HTTP transport, the client MUST set the `Mcp-Name` header, defined by SEP-2243, to the value of `params.taskId`. The `Mcp-Method` header carries the JSON-RPC method name. A status check therefore carries these headers:

```http
Mcp-Method: tasks/get
Mcp-Name: 786512e2-9e0d-44bd-8f29-789f320fe840
```

The proposal records the design as accepted. The current MCP specification is authoritative for anything changed afterward.